**Q: I've been poking around a skill-creator grading file, and besides the pass/fail items there's stuff about claims and notes. What are those for?**

In `grading.json`, the grader agent's output in Anthropic's skill-creator plugin (`anthropics/claude-plugins-official`), `claims` lists claims extracted from the output and verified. Each has `claim`, `type` (for example "factual"), `verified` and `evidence`. The `user_notes_summary` object is different: it holds issues flagged by the executor, sorted into three lists named `uncertainties`, `needs_review` and `workarounds`.

```json
"claims": [
  {
    "claim": "The form has 12 fillable fields",
    "type": "factual",
    "verified": true,
    "evidence": "Counted 12 fields in field_info.json"
  }
],
"user_notes_summary": {
  "uncertainties": ["Used 2023 data, may be stale"],
  "needs_review": [],
  "workarounds": ["Fell back to text overlay for non-fillable fields"]
}
```

A list can be empty, as `needs_review` is here.